**Listeners in the Claude Agent SDK email-agent demo**

The anthropics/claude-agent-sdk-demos repository contains an email-agent demo that automates a mailbox through listeners. A listener is a TypeScript file that responds to email events, and it can spawn a Claude subagent on demand by calling `context.callAgent()`.

Processing begins when a new message arrives and fires an `email_received` event. The event goes to a component called the ListenersManager, which finds the listeners that match it and invokes each one as `handler(email, context)`. When a listener finishes, it returns its result to the ListenersManager, which logs the execution.

Four layers take part in this flow. The code layer holds the listeners, such as a Finance Labeler, a Newsletter Archiver and a Priority Detector. The SDK layer holds the ListenersManager and the ListenerContext, the object that each listener receives as `context`. Claude subagents make up the AI layer, and the email layer consists of the IMAP Manager and a database. ListenerContext connects a listener to the AI and email layers: `callAgent()` goes to the subagents, which send structured output back; `addLabel()` and archive operations go to the IMAP Manager; and `updateEmailFlags()` goes to the database.

The demo calls this design "recursive". A developer writes a listener, the listener calls AI through `context.callAgent()`, the subagent returns a structured response validated against a schema, and the listener makes its decisions from that response. The cycle can repeat, because any listener can spawn multiple agents as needed. One caveat applies: the demo's Finance Email Labeler example marks its `callAgent()` version as applying "when callAgent is implemented", and marks keyword heuristics as the current implementation.